# Worked example: reading two tagged `text` blocks

In any remote session returned by the Compliance API (Claude Enterprise only), Anthropic's servers can add text for Claude to a `user` message. The transcript omits part of that text and does not always mark the part that remains. In Claude Tag and the new projects experience, some of it is wrapped in XML-style tags. The blocks below are illustrative, with made-up wording.

```json
{
  "type": "text",
  "text": "<session-context nonce=\"...\">Project instructions: write in British English.</session-context nonce=\"...\">",
  "truncated": false
}
```

This block comes from the first `user` message. A `<session-context nonce="...">` element holds the session's instructions and context, such as a project's instructions and memory. It usually sits at the start of the first `user` message, and here it is the whole message, which is a valid shape. The closing tag repeats the `nonce` attribute, so a parser searching for a bare `</session-context>` would miss it.

```json
{
  "type": "text",
  "text": "<system-note></system-note>Draft the launch email.",
  "truncated": false
}
```

A `<system-note>` holds a note for Claude, for instance how to handle the message or what changed in the session. This one is empty, and two explanations fit. Anthropic may have added a note whose text the transcript left out, which keeps the tags and sets no field to record the gap. Or a person may have typed the empty pair.

The first block is open to the same doubt, since anyone can type these tags into a message. A scan or review should include the text between tags in both cases. It should also allow for added text outside any tag, because marking is not guaranteed.